"Change this setting from None to Completed" reads one line in the fix-it email that a bicycle-courier app's Python script generates. The script fills one template for every red security control, assuming that a setting must be wrong.

That assumption does not hold for the Claude Compliance API's Security posture results. A `status` of `failed` means either that the current value misses the recommended value or that an attestation (a person's sign-off) which the response leaves out produced the result, with `attestation` `null`. No field names the kind of control. For `failed`, a `null` `current_value` marks a manual one.

```python
if control["status"] == "failed":
    manual = control["current_value"] is None
```

A manual control with `failed` was attested as Failed, so it needs different wording. An automatic one can also be `failed` although its check passes, when a Failed attestation is in effect.